# Worked example: pooled budgets in a Claude apps gateway

In a Claude apps gateway, a pooled budget is a single monthly limit that an entire group spends against. An admin creates one by adding `pooled_budget` to the request that sets the group's monthly cap:

```json
"pooled_budget": {"amount": "500000"}
```

That value means $5,000. The same request also carries the group's `scope`, `"period": "monthly"`, and `amount`, and this `amount` remains each member's own cap.

Suppose Dana belongs to three groups with pools: `eng-all` at $20,000, `eng-platform` at $5,000, and `data` at $5,000. Each of her requests counts against the first budget whose spend is still below its limit. Only when all three are used up is the request refused. The `pooled_conflict_rule` field in the `admin` block of `gateway.yaml`, which requires v2.1.319 or later, determines which budget comes first.

**With `default_order`, the default,** the largest limit leads and equal limits sort by ascending group name. Dana's order is `eng-all`, `data`, `eng-platform`.

**With `priority_list`,** the gateway tries the listed groups in list order, then the remaining groups by group name:

```yaml
admin:
  pooled_conflict_rule: priority_list
  pooled_priority_order: [eng-platform, eng-all]
```

Dana's order becomes `eng-platform`, `eng-all`, `data`. Once `eng-platform` reaches $5,000, her requests count against `eng-all`, and `data` pays only after that pool is exhausted too.

`pooled_priority_order` also needs v2.1.319 or later and is required when the rule is `priority_list`. It accepts up to 50 group names, each appearing once and spelled the way your identity provider sends it. If the example kept the list but dropped the `pooled_conflict_rule: priority_list` line, the gateway would ignore the list and log a warning at boot.